**The gap between a nightly export and a live breakdown**

When a machine has only just failed, the newest maintenance tickets, often the ones that matter most, are missing from an export produced the night before. Breakdowns happen in real time, while nightly exports do not. This staleness is named as the real cost of running without a connector to the plant's CMMS (computerized maintenance management system) in `breakdown-diagnosis`, a skill of Anthropic's Claude for Manufacturing plugin. Its instruction to Claude is to state the gap openly so that nobody mistakes the exported history for an up-to-date one.